**New to this, sorry. I bumped the `anthropic` Python library to 1.x and now something raises around my headers. One of the values is a `b"..."` thing. Could that be it?**

Very likely. A literal written as `b"..."` is a Python `bytes` object, and the 1.x SDK raises an error when a header value is `bytes`. Turn it into a string by calling `.decode()` before you pass it:

```python
tag = b"nightly-run"
client = client.with_options(default_headers={"X-Tag": tag.decode()})
```

Look through every place where your code builds headers, including `default_headers`, `extra_headers` and `with_options(default_headers=...)`. This is a breaking change in the move from 0.x, so each `bytes` value you find needs the conversion.